After switching to Claude Fable 5, a meal-planning app's weekly menus got worse. The developer had kept the agent's skill, a reusable set of task instructions, exactly as it was tuned for an earlier model: forty numbered rules covering sentence order, ingredient grouping, and which step to perform first. Her instinct is to add rule forty-one.

Removing rules is the more promising direction. Skills developed for prior models are often too prescriptive for Claude Fable 5, and they can degrade the quality of its output. Anthropic recommends refactoring existing prompts and skills when adopting the model.

She can generate menus with the old skill and again with the older instructions taken out, then compare the two sets. Wherever the default performance of Claude Fable 5 is better, she should consider deleting the instruction.